**I'm new to running the Claude apps gateway and saw `could not connect to Postgres at boot, attempt 1 of 3` in the log. Should I worry?**

Check the reason and what happened next. With any reason other than `remaining connection slots are reserved`, the line means the database wasn't reachable yet when the Claude apps gateway started, for example on a cold instance whose network was still coming up. If the gateway then finishes booting, no action is needed.

If it exits with `could not connect to Postgres`, check `store.postgres_url`, including that it names one host, and check the network path to the database. When the attempts time out instead of being refused, raise `store.connect_timeout_seconds` so each attempt gets longer.